Connectors in Claude for PowerPoint work in two directions. They are integrations with tools like Google Drive, Notion or Confluence, and through them Claude can pull data from a connected source to build slides. When the user is done, Claude can also write back to those tools. Connectors that were set up in Claude.ai carry over to this PowerPoint add-in.